On a work trip, sales rep Bartholomew asks Claude for Android to find nearby parks for jogging, then to summarize his workouts this month. Each question brings up a request for access, although drafting emails never did.

These two features need permission. Location and Maps require it when Claude needs to access his location, as it does for nearby suggestions. Health Connect, Android's centralized platform for health and fitness data, also requires it, and Claude requests access to specific health data categories when needed. Bartholomew approves the location prompt, then picks the data types to share on the Health Connect permissions screen.

Members of Team or Enterprise plans can't access the location tool at this time. Health features are in beta on Pro, Max, and Ultra plans only, require Android 14 or later, and are limited to users in the US.